A commercial director at a drug company is trying to get a therapy to the right patients sooner and asks whether AI agents have a place in that work. Chris Mansi, MD, CEO and co-founder of Viz.ai, takes up the question on Anthropic's healthcare solutions page. He says commercial pharma teams are entering an era where real-time clinical intelligence and AI agents "fundamentally change how therapies reach the right patients at the right time." On the models themselves, his view is that "Anthropic's models are unmatched in their reasoning capabilities and safety design." He adds that the collaboration accelerates a shared mission "to ensure that clinical-grade agentic AI becomes a trusted, transformative force across global pharma." These are Mansi's judgments as a partner, and the director should weigh them as such.